**Our scanner sometimes takes a while. Is the Inference hooks deadline fixed, and what's the smallest valid "go ahead" I can send back?**

The deadline is configurable. Your AI security server has to respond within the verdict timeout that your Claude Enterprise organization sets, and the default is 5 seconds. Compare your scanner's latency to the configured value, because missing the timeout hands the outcome to your failure handling setting, which either blocks the request or allows it without inspection.

The verdict, your server's allow or deny answer, is a small JSON object. This one lets inference proceed:

```json
{"action": "allow"}
```

A deny verdict additionally carries the reason to show the user, which goes in the `deny_reason` field.